**Q: A colleague told me to go to the "Data retention page" in Claude Console, so I tried guessing a link ending in /settings/data-retention. What's the actual address?**

The Data retention page of Claude Console is at platform.claude.com/settings/privacy. The path ends in `privacy`, even though the page is named Data retention, so a guess based on the page title won't match. If your colleague sent you there about feedback, look for Usage data and feedback once the page opens. That is where an Admin of the Console account toggles the switch that controls whether organization members can submit thumbs up / thumbs down feedback to Anthropic.